A backend developer's change has been thrown out of the merge line and re-added four times today, during the busiest hours for merging. He asks whether the infrastructure team should open an incident.

The On-Call Kit's fictional example merge-queue reference, in Anthropic's anthropics/oncall-kit repository, would say no. Its correlation table says that one pull request (PR) evicted repeatedly, while its base is racing a high-merge-rate window, usually means rebase churn: "the PR keeps going stale mid-flight". The response is to suggest that the author merge during a quieter window, since this is "not an infra incident".

This row has weaker backing than the others in the table. Its provenance reads "seen 1×, unverified: INC-119", so even inside the fictional example the pattern was observed once and was not verified.